**Q: Our developers mostly use the Code tab in Claude Desktop. I already locked Claude Code's managed settings to our org ID for the HIPAA rollout, so I assume Desktop inherits that?**

That isn't enough for the Code tab. The key you set, `forceLoginOrgUUID`, holds your organization ID and restricts sign-in to your organization. If developers use the Code tab of Claude Desktop, you also need to set `forceLoginOrgUUID` in the Claude Desktop policy.

When the key exists only in Claude Code's managed settings, a developer who already uses a Claude API key or a Claude Console account in Claude Desktop can keep running Code tab sessions with it. Set the key in both places. An Owner of your Claude Enterprise organization can copy the ID from claude.ai/admin-settings/organization.